The financial analysis plugin is one of five finance plugins that Anthropic built for Cowork. It supports the baseline workflows that, according to Anthropic, all finance analysts need: market and competitive research, financial modeling, and PowerPoint template creation and quality checking. The other four Anthropic plugins (investment banking, equity research, private equity and wealth management) support workflows specific to key finance functions.